**Q: I mounted my repo into a Claude Managed Agents session and the agent can edit files fine. Why can't it open a pull request?**

A `github_repository` mount in Claude Managed Agents is filesystem-only. It puts the repository's files in the session's sandbox, but it doesn't include a tool for creating pull requests. For that, the agent also needs the GitHub MCP server declared in its config.

With both in place, the work goes in three steps:

1. The agent edits files in the mounted repository.
2. It pushes the branch using the `bash` tool.
3. It opens the PR by calling the GitHub MCP server's `create_pull_request` tool.

Expect two credentials: the mount takes an `authorization_token`, and the GitHub MCP server needs its own credential in a vault.